Bufo, the frog in Anthropic's claude-desktop-buddy repository, did not originate with that project. His README says he started life as a custom emoji set, known as the "bufo pack", that spread through tech-company workspaces in the late 2010s "and never left." The same README describes him as having a reaction face for every situation and as, by all accounts, "just trying his best."